**Worked Example: Checking a Passage of Legal Writing with the Descrybe Connector**

Suppose a researcher has a paragraph that cites several U.S. cases, mentions one of them with a messy reference, and quotes an opinion. The researcher uses Claude with the Descrybe Connector, which comes with the Descrybe Legal Engine plugin in the Claude marketplace and gives Claude legal research tools for primary law. The sequence below is one possible order of work, built from the capabilities that the plugin's listing describes.

1. **Pull out the authorities.** The researcher pastes the paragraph. The connector can extract authorities from pasted text, and its tools include `extract_case_references`.
2. **Identify each case.** The connector can find cases from citations or from messy references, so both kinds of mention in the paragraph fall within its described scope. The matching tool name is `find_case_from_reference`.
3. **Read the material.** The connector can retrieve summaries, case PDFs and focused opinion passages. The related tools are `get_case_summary`, `get_case_pdf` and `get_case_passages`, and the tool list also includes `get_case_details`.
4. **Check the quotation.** The connector can verify quoted language against known cases, and it has a tool named `verify_quote`.
5. **Check treatment and citing cases.** The connector can check a case's treatment status and find the cases that cite it. The tools named `check_case_status` and `find_cases_that_cite` correspond to these two tasks.